**Q: Okay, so I love that Claude has a Marketing plugin, but the drafts don't sound like our brand at all. How do I get it writing like us and planning for our actual audiences?**

The pre-built Marketing plugin ships with generic skills, so customize it. Select it in your Claude plugins, choose **Edit with Claude**, and supply three things. First, connect your CMS and analytics. Second, share your audience segments, channel mix, and style guide. Third, reference your brand guidelines and past campaigns that performed.

Claude writes what it learns into the plugin's skills. From then on, `/draft-content` writes in your voice for your formats, and `/campaign-plan` builds briefs for your audiences and channels. Click **Save plugin** to add the customized version to your account.